`.claude/hillclimb/<flow>/report.html` is the deliverable of the `/claude-api build-eval` workflow, which builds an eval for a Claude-powered application. It is a viewer, and per-case detail lives in it. The handover therefore points the user at this file together with a one-line headline such as "baseline scores X on N cases". The neighbouring `results.jsonl` holds raw JSON and counts as an implementation detail rather than something to hand over.